Amara coordinates volunteers at a community tech nonprofit. A chat assistant works on her laptop, but the other volunteers need to try it from a shared web address. The app is the Claude Customer Support Agent quickstart from the anthropics/claude-quickstarts repository, and its README describes deployment through AWS Amplify.

The steps run in this order:

1. In the AWS Console, select Amplify.
2. Click "Create new app".
3. Select GitHub, or another preferred provider, as the source.
4. Choose the repository.
5. Edit the YAML file with the build settings the README provides.
6. Create a new service role or use an existing one.
7. Open "Advanced settings" and add the environment variables.
8. Click "Save and deploy" to start the deployment.

If Amara creates a new service role, one task remains after deployment: attaching the "AmazonBedrockFullAccess" policy to that role in the IAM console so the app can interact with Amazon Bedrock.